**Worked example: one registry question in Carta Healthcare's Lighthouse**

Clinical data abstraction is the extraction of answers for clinical registries from hospital documentation such as physician notes, lab results, medication records and surgical reports. Typical questions cover infection within 30 days of surgery, BMI at admission and door-to-balloon time. This example follows another typical one through Lighthouse, Carta Healthcare's Claude-powered abstraction platform, using the two-phase pipeline that Anthropic's case study describes.

*Question: were antibiotics administered within the correct window before incision?*

1. **Extraction.** In the first phase of the pipeline Carta implemented, Claude Haiku 3.5 and Claude Sonnet 4 extracted relevant information from medical documentation. They processed both structured data and unstructured clinical notes.
2. **Synthesis.** In the second phase, Claude Sonnet brought all the extracted evidence together, scored and ranked it, and formulated a suggested answer to the registry question.
3. **Validation.** Lighthouse offers the abstractor a suggested answer with a justification and direct citations from the medical record. The abstractor's task is to validate the finding rather than hunt for it. The case study reports that the two-phase design improved accuracy and lightened the validation burden.
4. **Correction.** If the abstractor notices an issue, the team adjusts prompts instead of rewriting code, and the change can be tested in production that same day. This is possible because the system is built around Claude's understanding of natural language, and it leaves the people who understand clinical nuance in control of the system's behavior.

Throughout, Claude reads the data semantically and with attention to clinical context. According to the case study, the system can turn up evidence that a manual reviewer might overlook, including documentation buried deep in a chart or originating in encounters from years before.